**Q: I run Claude Code in a Code Mode session. My `autoMode.hard_deny` rules get checked on every tool call the code makes, right?**

They're applied at a different level. In a Code Mode session, the auto mode classifier applies `hard_deny` (actions to block even when the user asks) and `soft_deny` (destructive actions that user intent can clear) to each piece of code as a whole, before the code runs.

To block a specific tool call that the code makes, use a `permissions.deny` rule. The two mechanisms are also written differently: `autoMode.hard_deny` and `autoMode.soft_deny` entries are prose descriptions that the classifier reads as natural-language rules, while `permissions.deny` rules are based on tool patterns.